During code review of a weather-alert summarizer, a teammate asks why the calls to Claude never say which version of the API they expect, and suggests hard-coding it on every request.

No such code is needed with the Anthropic TypeScript SDK. It automatically sends the `anthropic-version` header, set to the API version for that major version of the SDK.

An override is possible per request, through `headers` in the second argument:

```typescript
const message = await client.messages.create(
  {
    max_tokens: 1024,
    messages: [{ role: "user", content: "Summarize this alert." }],
    model: "claude-opus-5-6"
  },
  { headers: { "anthropic-version": "My-Custom-Value" } }
);
```

Doing so carries a risk: it might result in incorrect types and other unexpected or undefined behavior in the SDK. With no specific need for another value, the summarizer's developer leaves the header to the SDK.